**How to switch to Claude Fable 5.2**

**Step 1: Confirm the platform.** Anthropic offers Claude Fable 5.2 in five places: the Claude API, Claude Platform on AWS, Amazon Bedrock, Google Cloud and Microsoft Foundry.

**Step 2: Select the model.** There are three ways to do it.

- Pick Fable 5.2 in the model selector.
- In Claude Code, version 2.1.321 or later, run this command:

```
/model fable
```

- From code, such as a Messages API call, set the model to this ID:

```
claude-fable-5-2
```

**Step 3: Check whether the setup includes computer use.** To use computer use with Fable 5.2, switch to the following toolset:

```
computer_toolset_20260801
```

Amazon Bedrock is the exception, since it doesn't need this toolset.

**Step 4: Check whether the setup includes the advisor tool.** The model serving as advisor is restricted when the advisor tool is used with Fable 5.2. It has to be either Claude Fable 5.2 itself or Claude Mythos 5.2, which is the same model offered to organizations in Anthropic's Cyber and Life Sciences Verification Programs. A setup that names any other model as advisor needs to be changed.

Steps 3 and 4 are conditional. They apply only to setups that use computer use or the advisor tool with Fable 5.2, and Step 3 can be skipped on Amazon Bedrock.